# How to Advertise an MCP Extension on Protocol Version 2025-11-25 or Earlier

Extensions, the optional additions to the Model Context Protocol (MCP), became an official part of the protocol in version `2026-07-28`. Many SDKs, clients and servers were already negotiating them before then, during the `initialize` handshake of `2025-11-25` and earlier versions. These steps follow that older pattern.

**1. Confirm two prerequisites.** Check that your SDK is able to send and receive the `capabilities.extensions` field. Check also that the extension you want supports the protocol version that gets negotiated.

**2. List the extension in the client's request.** It goes in `params.capabilities.extensions`:

```json
{
  "jsonrpc": "2.0",
  "id": 1,
  "method": "initialize",
  "params": {
    "protocolVersion": "2025-11-25",
    "capabilities": {
      "elicitation": {},
      "extensions": {
        "io.modelcontextprotocol/ui": {
          "mimeTypes": ["text/html;profile=mcp-app"]
        }
      }
    },
    "clientInfo": { "name": "ExampleClient", "version": "1.0.0" }
  }
}
```

**3. List it in the server's response.** The server uses `result.capabilities.extensions`:

```json
{
  "jsonrpc": "2.0",
  "id": 1,
  "result": {
    "protocolVersion": "2025-11-25",
    "capabilities": {
      "tools": {},
      "extensions": { "io.modelcontextprotocol/ui": {} }
    },
    "serverInfo": { "name": "ExampleServer", "version": "1.0.0" }
  }
}
```

Identifiers and settings objects (the values under each identifier) obey the same rules here as in `2026-07-28` and later.

**4. Read what the peer declared.** The other side may leave out `extensions` entirely, or include it without the identifier you are looking for. In both cases treat that extension as unsupported and apply graceful degradation: fall back to core protocol behavior, or reject the request with an appropriate error when the extension is mandatory.